**Quickest way to run all my plugin's evals in Claude Code?**

Change into the plugin's root directory and run:

```bash
claude plugin eval .
```

The `.` is the target. A plugin root as target means every case under that plugin's eval directory runs, with the plugin you're standing in loaded. This is how most people invoke the command while developing. Leaving the target off also works, because `claude plugin eval` then treats the current directory as a path. The command requires Claude Code v2.1.269 or later, and a suite normally lives in a directory named `evals/` inside the plugin.